The owner of a translation bureau wants each new agent session to begin with its instructions already in place, so that no staff member has to type an opening message. Her contractor looks for a way to attach that first message to the deployment itself.

Managed Agents deployments, in the Claude API's beta Deployments API, have an initial event for this: an event sent to a session immediately after the session is created. Its type is `BetaManagedAgentsDeploymentInitialEvent`, and its params counterpart is `BetaManagedAgentsDeploymentInitialEventParams`. Three event kinds are supported:

```
user.message
user.define_outcome
system.message
```

The contractor picks one of these three for the bureau's opening event. On the params side they correspond to `BetaManagedAgentsUserMessageEventParams`, `BetaManagedAgentsUserDefineOutcomeEventParams` and `BetaManagedAgentsSystemMessageEventParams`.